**I was about to add a background timer that refetches my Idira SWA token and pushes it into the Anthropic client. Is that how it's done?**

You don't push tokens in; the SDK asks for them. With Workload Identity Federation, the Anthropic Python SDK calls the `identity_token_provider` function you gave `WorkloadIdentityCredentials` each time it needs a new access token. For Idira Secure Workload Access (SWA), that function fetches a JWT-SVID, the short-lived JWT carrying your SPIFFE ID, from the SWA Agent and returns it as a string:

```python
from spiffe import JwtSource

jwt_source = JwtSource()


def fetch_jwt_svid() -> str:
    svid = jwt_source.fetch_svid(audience={"https://api.anthropic.com"})
    return svid.token
```

Pass the function itself, as `identity_token_provider=fetch_jwt_svid`, and return `svid.token` instead of the `svid` object.